**Q: I administer Claude for our organization. Which memory-related events show up in the audit log? Would I see it when a member edits something Claude remembers?**

A member's edit wouldn't appear, because individual members' memory edits aren't logged. Audit logging for Claude memory is available on Enterprise plans only, so it isn't available on the Team plan.

On Enterprise, the system logs when owners turn org-level memory controls on or off, and standard conversation access logging applies to memory entries. Data exports are a separate matter from the log: memory entries are included in standard conversation history exports, and turning memory off doesn't remove them from those exports.